A nonprofit's volunteer-scheduling bot and its newsletter drafter both call the Claude API, each with its own API key. The lone developer had begun logging token counts to a text file so that the board could see how much each tool consumed and what that came to in dollars.

The Developer Console already reports this. On June 27, 2024, Anthropic added Usage and Cost tabs that show API usage and billing broken down by dollar amount, token count, and API keys. The Usage tab is at https://console.anthropic.com/settings/usage, and the Cost tab is at https://console.anthropic.com/settings/cost. Since the bot and the drafter use separate keys, the breakdown by API key separates the two tools. On December 4, 2024, both pages also gained the ability to group by API key.